**Why does the Claude Code `Large workflow` warning fire at different agent counts?**

*My teammate and I ran similar dynamic workflows. I got the `Large workflow` warning, she didn't. Isn't the threshold always 25 agents?*

Not always; two settings affect it. The first is the size guideline, which tells Claude how many agents to aim for. When you pick a guideline yourself, its agent count takes the place of the 25-agent threshold. If you leave the built-in default guideline untouched, the threshold stays at 25.

The second is ultracode. A session with ultracode turned on doesn't display the warning at all, since enabling ultracode already counts as opting in to large runs. Check whether your teammate chose her own guideline or had ultracode on.